**Q: So Duvo builds API integrations into each customer's ERP and supplier portals, I take it?**

A: That isn't how it works. Duvo's Claude-based agents operate enterprise systems through their actual interfaces, not through APIs that may not exist. Ondrej Romancov, Duvo's Head of Product Engineering, credited computer use and MCP (Model Context Protocol) in Anthropic's case study: "Claude's computer use and MCP integrations are what made this technically possible." He added: "Before that, the heterogeneity of enterprise stacks was an unsolvable problem for automation." The case study notes elsewhere that no two companies use the same stack.